**What happens when an HTTP MCP server returns `401` to the Inspector**

No preparation is required before connecting the MCP Inspector to an HTTP MCP server that is protected. The sequence is that the Inspector attempts the connection, the server responds with `401`, and the Inspector treats that response as the trigger to handle authorization. It does so by running the OAuth flow, after which it tries the connection again.